The on-call engineer at a logistics startup wants a customized Claude plugin to name the system her team checks when a service slows down. The cowork-plugin-customizer skill, part of the cowork-plugin-management plugin in Anthropic's knowledge-work-plugins repository, handles this under the analytics category of its reference file search-strategies.md. That file gives query patterns for gathering organizational context during plugin customization, and for analytics it suggests two searches:

```
"Datadog" OR "Grafana" OR "Mixpanel"
"monitoring" OR "observability"
```

One line names three products. The other uses general terms, which can match text about the tool even when it is not one of those three. The clues the reference says to look for are dashboard links and alert configurations. A dashboard link shared during an incident, or a document that sets out the team's alerts, would fit those descriptions.